**Stepping through a Ruby tool loop by hand**

When code should advance a tool conversation one message at a time and judge each result before going on, a step-by-step call suits the job. The beta tool runner in the Anthropic Ruby SDK (`client.beta.messages.tool_runner`) offers one that returns a single message per call, and a `nil` result is the signal to leave the loop. The method is `#next_message`.

```ruby
loop do
  message = runner.next_message
  break if message.nil?
  puts message.content
end
```